**Where to connect, and who is allowed to**

Marcus manages Claude for a logistics company, but the Google Cloud project belongs to Hana on the infrastructure team. He wants Claude in Slack to call Google APIs and is unsure which of them should do what.

The Claude side happens on the **Federated agent access** page (claude.ai/admin-settings/claude-tag/federated-cloud-access), under **Claude Tag** in the admin settings sidebar. Google Cloud identities are connected in its **Cloud roles** section. Connecting one needs an organization Owner or an admin with full Claude Tag management permission, so Marcus checks that he holds one of those roles.

Hana does the Google Cloud side. Marcus gives her the values from Claude's admin settings along with the required pool and provider settings, and she builds the workload identity pool in her project. The console steps in Claude stay with Marcus.